A bakery's order-taking chatbot got a notice from Anthropic about flagged traffic. The developer sees IDs in the record but no conversation text, and wants the shortest Python script that prints one exchange.

The record is a Safety Case, and its `transcripts` list holds an `item_id` for each flagged message. The Safety Cases API, in beta as part of the Compliance API, returns the message for that ID. With the Python SDK:

```python
client = anthropic.Anthropic()

item = client.beta.compliance.review.items.retrieve("msg_01XFDUDYJgAACzvnptvVoYEL")

print(item.to_json())
```

On Claude Platform the client takes no key here. The SDK gets an access token scoped `flagged_messages:read` from a CLI sign-in or federation settings, and obtaining it requires the admin role in the Claude Console organization. `ANTHROPIC_API_KEY`, `ANTHROPIC_AUTH_TOKEN`, and any other overriding variable must be unset first. The printed JSON includes the stored exchange and the recorded sender.